On his work laptop, Kwame has a Claude Code plugin folder named `deploy` in `~/.claude/skills/`. Typing `/deploy` works, but `/deploy:rollback` has vanished, along with the plugin's agents. He runs `claude plugin list` and finds neither the plugin nor any error.

That pattern fits a skills-directory plugin blocked by managed settings, the settings an administrator controls. For a skipped folder, `/plugin` and `claude plugin list` show no plugin and no error. Its `/<name>:<skill>` commands and agents are missing, as are its hooks and MCP servers.

The surviving command has a separate explanation. Unless skills are among the locked kinds of customization, a `SKILL.md` at the folder's root still loads as a plain skill. So `/<name>` keeps working, and the **Installed** tab of `/plugin` lists that skill under **Skills**. Kwame can run `/status` to see whether enterprise managed settings apply to him.